Before approving a configuration change, Noor, who tracks engineering spend at an education technology company, raises a worry. The platform team wants the Claude apps gateway to wrap prompts in extra markers for Bedrock's filters, and she suspects this will inflate token counts and break caching across long sessions.

The change is `input_tagging`, a key in a Bedrock upstream's `guardrail` block. It makes the gateway add the input tags that an Amazon Bedrock guardrail's prompt attacks filter needs, and it requires Claude Code v2.1.316 or later on the gateway server.

In Anthropic's testing, a tagged session kept its prompt cache reads from one prompt to the next, and the tags added no input tokens. That is a test result, and the team can watch both measures during its own trial. A test gateway comes first anyway, since Amazon Bedrock's documentation says every filter stops evaluating untagged content once a request carries tags.